**Matching a need to the Port IO plugin for Claude**

A team that uses Port and is considering the Port IO plugin can check its needs against what the Claude marketplace listing claims and against the names of the plugin's tools.

**Does the team want to ask about its services?** The listing says that services, their dependencies and their ownership can be queried in natural language.

**Is the aim to assess how services are doing?** Analysis of scorecards and service health is among the listed capabilities, and two tools carry the scorecard name: `list_scorecards` and `upsert_scorecard`.

**Should Claude run something as well as report on it?** By the listing's account, the plugin executes self-service actions and workflows that are governed and have built-in guardrails. The tools named for actions are `list_actions`, `run_action` and `upsert_action`.

**Does the work involve a specific Port object type?** Blueprints, entities, scorecards and actions each come with both a list tool and an upsert tool ("upsert" being the common term for create-or-update). Besides the scorecard and action pairs, these are `list_blueprints` with `upsert_blueprint` and `list_entities` with `upsert_entity`. Integrations differ: the plugin has `list_integrations` and no upsert tool for them.

The complete set of 12 tools, in the order that the listing gives them, is:

```
list_blueprints
list_entities
list_scorecards
list_actions
run_action
search_port_knowledge_sources
load_skill
upsert_blueprint
upsert_entity
upsert_scorecard
upsert_action
list_integrations
```